**Connecting Claude to a remote MCP server outside the Connectors Directory**

To use a remote MCP server with Claude, Cowork, or Claude Desktop beyond what the Connectors Directory offers, a person can add the server themselves. Such a service may not have been verified by Anthropic, so the server should come from a trusted organization and its authentication permissions deserve a careful look. Pro, Max, Ultra, Team, and Enterprise users have this option, and so do Free users, who may add just one. The feature is called a custom connector.